Reading a grade in a Claude eval means little if the exchange shown beside it, or the cost attached to it, came from a different request. For that reason the layout of the results is flexible but their contents are not. Whatever format is chosen, a case stores its grade, cost, `usage` and complete transcript, each taken from the same model call.